**Cloud provider upstreams and the forward proxy (Claude apps gateway)**

Amazon Bedrock, Claude Platform on AWS, Claude Models on Google Cloud (Anthropic managed), Google Cloud's Agent Platform, and Microsoft Foundry upstreams are inference destinations for the Claude apps gateway. When the gateway has `HTTPS_PROXY` set, requests to them hand the hostname to the proxy by default, and Google group lookups do the same. Activating proxy-only egress, the mode on v2.1.277 or later that sends unresolved hostnames to the proxy, leaves these requests unchanged.